**Audit log: reconciling a bookmark folder of Claude model documents**

*Goal.* Check a shared bookmark folder against the "Model cards" page of the Claude Platform documentation (https://platform.claude.com/docs/en/resources/overview), which links Anthropic's detailed documents about Claude models. The expected total is 23, made up of 21 titled "System Card" and 2 titled "Model Card". The folder held 19.

*Gap 1 and gap 2: the model cards.* Whoever built the folder had collected only titles ending in "System Card". That skipped the two oldest documents, which use the other name. Added the Claude 2 Model Card, covering the Claude 2 models (https://www.anthropic.com/claude-2-model-card), and the Claude 3 Model Card, covering the Claude 3 models (https://www.anthropic.com/claude-3-model-card). Count: 21.

*Gap 3: the PDF.* Every bookmark pointed to www.anthropic.com, but one document is hosted on www-cdn.anthropic.com. It is the Claude Haiku 3.5 and Sonnet 3.5 System Card, at https://www-cdn.anthropic.com/c7822cdc35ad788ec87e14b3a9d45010f1f86c38.pdf. Added it, with a label saying that Claude 3.5 models appear in two documents: this PDF, and the Claude 3 Model Card, which includes the latest 3.5 addendum. Count: 22.

*Gap 4: Claude Mythos Preview.* The folder had the three cards that Claude Mythos 5, 5.1 and 5.2 share with Claude Fable models, and its author had assumed those covered the whole Mythos name. Claude Mythos Preview is documented alone, in the Claude Mythos Preview System Card. Added https://www.anthropic.com/claude-mythos-preview-system-card. Count: 23.

*Result.* The folder now matches: 21 system cards and 2 model cards.